A developer at a logistics firm, Kwame, has been asked to change one label on a project that carries several others. His worry is that sending a single change will wipe out the labels his colleagues added earlier.

Update Project Tags, one of the Claude API's beta organization endpoints, handles this case. It sets or removes a project's tags through a POST request:

```
POST /v1/organizations/apps/projects/{claude_project_id}/tags
```

The operation merges the changes into the tags the project already has, and values for keys that the request doesn't name are kept. Kwame therefore names only the key he wants to set or remove, with his project's ID substituted for `{claude_project_id}`. He doesn't have to resend his colleagues' tags to preserve them, since the keys he leaves out hold on to their existing values.